The `chat()` method of `InstantCompactingChatSession`, a Python class in the Claude Cookbook's session memory compaction recipe, runs one conversation turn through the Anthropic SDK and then looks ahead. After storing the assistant reply, it asks `_should_init_memory()` or `_should_update_memory()` whether the session memory, a summary of the conversation, is due for work. If so, it starts a background update before compaction is needed. It returns the reply, the usage object and a status of `"initializing"`, `"updating"` or `None`.

```python
background_status = None
if self._should_init_memory() or self._should_update_memory():
    self._trigger_background_update()
    background_status = "initializing" if self.session_memory is None else "updating"
return assistant_message, response.usage, background_status
```